**Why the delete guard let a test slip through**

Lena runs a small game studio and wrote a guard in her Claude Code plugin against recursive deletes. While testing, she swaps the order of two flags and the guard stays silent. Her script contains this check:

```bash
if [[ "$command" == *"rm -rf"* ]]; then
  echo "Dangerous command detected" >&2
  exit 2
fi
```

The hook migration guide in the plugin-dev toolkit uses this same hard-coded match as its example of a weak command hook, meaning a hook that runs a script. It checks only for the exact "rm -rf" pattern, so variations like `rm -fr` or `rm -r -f` get past it. Other dangerous commands, such as `dd` and `mkfs`, are missed too. The guide adds that the script has no context awareness and requires bash scripting knowledge. Its proposed replacement is a prompt hook with criteria in natural language.